Aisha's checkout flow waits on a Claude API review and has a hard timeout, so the slow cases worry her more than the typical one. She assumed the smallest model, turned up to be thorough, would be safest.

The number to watch is p90, the time within which 90% of tasks finish, and Haiku 5.5 can be slower there than larger models. In the Claude Cookbook's latency eval (November 2, 2026), Haiku 5.5 at high effort had a p90 of 15.7s. That was 3.9 seconds longer than Opus 5.5 at medium (11.8s) and 7.8 seconds longer than Sonnet 5.5 at low (7.9s). Haiku 5.5 at high did score 2.2 points higher than Sonnet 5.5 at low, while writing 3,441 output tokens per task.

Aisha should measure p90 and accuracy for each model and effort pair on her own tasks and compare them with her timeout.